The Kolena connector for Claude builds a document-review Agent out of a natural-language description. A user spells out three things: the fields, the checks and the judgment calls that make up the review. Kolena's marketplace listing says that Kolena then codifies these into an Agent, which applies the same rules to every lease, invoice or filing that arrives afterwards. The listing presents this as a step beyond reading one file at a time.